# Decision guide: what members may add themselves in Claude for Government

Four switches under Integrations on the admin portal's **Config** page decide what members can bring in on their own. Three start off and one starts on. They also differ in how they treat things that members added earlier.

**Should members install plugins from marketplaces they pick?** Turn on **Let members add plugin marketplaces**. It defaults to off and applies to Claude Desktop 1.37937.0 or later and Claude Code. While it is off, marketplaces that members added earlier are hidden, which needs Claude Desktop 2.16120.0 or later.

**Should members upload plugin files or have Claude build a plugin for them?** Turn on **Let members add their own plugins**, also off by default and covering the same products and version. Leaving it off does not remove anything, since plugins that members uploaded or created before stay installed.

Both plugin switches, while off, narrow **Plugin sources**, the Claude Code setting for which marketplaces members can install plugins from.

**Should members run local MCP servers in Claude Desktop?** **Let members add their own connectors** permits this under **Settings**, then **Developer**. It defaults to off, and in that state Claude Desktop ignores connectors already added under **Developer**.

**Should members have their own skills?** **Let members create skills** is on by default and lets them create or upload skills in Claude Desktop 1.25927.0 or later and in Claude for Microsoft 365. Skills that members already made keep working.

To allow skills without allowing member-made plugins, keep both defaults. Claude Desktop members use **Create a plugin** and **Upload plugin** for skills, and those actions add only skills while **Let members add their own plugins** is off.